**MCP tools loading upfront after a gateway error**

A developer behind an LLM gateway may find that Claude Code keeps working after a `400` or `422`, but with all MCP tools loaded upfront for the rest of the conversation. Claude Code has resent the request without `defer_loading` fields and `tool_reference` blocks, because the error mentioned tool search or had a cause it couldn't identify, and the resend succeeded. Nothing has to be altered on the gateway, although the rejection-and-resend pair can reappear in logs at the next tool search attempt. This is the retry without tool search, available from v2.1.305.